# Decision guide: sourcing and distributing plugins in a Claude organization marketplace

Owners on Claude Team and Enterprise plans make two choices for a plugin marketplace: how plugins get in, and how they reach members. Cowork and Skills must both be enabled before marketplaces can be used.

## How plugins get in

Repository sync from GitHub or GitLab is the recommended approach when:
- plugins are maintained in version control with CI/CD,
- several developers work on them together, or
- updates should propagate automatically.

Manual upload of plugin ZIP files is recommended when:
- you are prototyping quickly or shipping a one-off tool,
- a non-engineering team builds the plugin,
- the environment has no GitHub or GitLab access, or
- you want to test a plugin before adding it to a synced repo.

The two approaches can run in parallel as separate marketplaces. GitLab users can sync from gitlab.com or a self-managed instance, with two caveats: the support is in beta, and it applies only to marketplace sync. Claude Code cloud sessions don't work with GitLab repositories yet.

## How plugins reach members

Each plugin carries one of four installation preferences.

| Goal | Preference |
|---|---|
| Everyone gets it and may turn it off | Installed by default |
| Members add it themselves from the Discover tab | Available to install |
| Nobody sees it, as when staging or deprecating | Not available |
| Everyone gets it and cannot remove it | Required |

Plugins set to "Installed by default" or "Required" also install in Claude Code for users who sign in with their Claude account. There the plugin's hooks, sub-agents, and MCP servers run on the user's computer, and a "Required" plugin can't be disabled. Review a plugin's hooks before choosing "Required."